The "Non-fillable fields" instructions in FORMS.md, part of the pdf skill in Anthropic's anthropics/skills repository, apply when a PDF has no fillable form fields. In that case Claude fills the form by adding text annotations. To find the coordinates for them, it first tries to extract coordinates from the PDF structure, which the skill describes as more accurate. Visual estimation is the fallback, used if needed.